A customer who agrees to pay Anthropic for Claude usage in another company's app confirms it on an approval page, which states that charges fall under the organization's existing billing terms. To reach that page, the customer clicks the app's linking button, signs in to Claude, and chooses among organizations if there are several. Creating an account or a Claude Console organization and adding credits can happen along the way. A monthly spend limit for the app is optional, except that an app still in testing needs one of $50 or less. These steps are the customer side of linked billing, which is in beta.